To tell whether a Claude workspace falls under Anthropic's bucket-based Zero Data Retention beta, look at its storage. On Anthropic-managed storage, encrypted copies of that workspace's prompts and responses are stored by Anthropic, which puts the workspace outside the offering. Supplying a bucket of your own is required, not optional. This requirement belongs to Enterprise Frontier Safeguards (EFS), which is open to eligible organizations that use Claude's most capable models.